# Which Claude Tag credential auth type am I editing?

A Claude Tag Bundle credential, a secret that Claude Tag adds to a session's requests to an outside service, authenticates in one of four ways. When you send `auth` to the Claude API's beta Update Bundle Credential endpoint, its `type` has to equal the type the credential already has. Identify the type first, then apply its update rule.

**If the service receives fixed headers, the type is `bearer`.** Each header overrides a header of the same name that the session sent. The `auth` object you send replaces the whole object.

**If the service receives a username and password by HTTP Basic authentication, the type is `basic`.** The `username` is 1 to 512 bytes. The `password` may be empty and may run to 8,192 bytes. The API returns neither value. This type is also replaced as a whole.

**If Claude Tag obtains an access token with a Google Cloud service-account key, the type is `gcp_service_account_key`.** Its `scope` holds one or more OAuth scopes separated by spaces. Its `subject` is the email address of a Google Workspace user to act as, and null means acting as the service account. Fields that you omit stay unchanged.

**If Claude Tag obtains an access token with a signed JWT (RFC 7523), the type is `oauth2_jwt_bearer`.** The `token_endpoint` is the HTTPS URL that trades the JWT for the access token. Omitted fields stay unchanged here too. Four fields fill the JWT's claims:

| Field | Claim | Effect of null |
|---|---|---|
| `audience` | `aud` | not nullable |
| `issuer` | `iss` | not nullable |
| `scope` | `scope` | no claim sent |
| `subject` | `sub` | no claim sent |